The cursor of an emit-only event type, as described in the non-normative SDK guidance of SEP-3415 (MCP Events Extension, created 2026-10-05), is a sequence number local to the SDK's in-memory ring buffer and scoped to the server process. A server restart invalidates all such cursors. Clients then receive `truncated: true`, the signal that events were skipped, together with a fresh cursor. Events emitted during server downtime cannot be recovered, which matches what push-only upstream sources themselves guarantee.